**Five quality metrics for single-cell RNA-seq cells**

The bio-research plugin in Anthropic's knowledge-work-plugins GitHub repository contains a skill called single-cell-rna-qc. One of its reference files, `scverse_qc_guidelines.md`, describes quality control (QC) best practices for single-cell RNA-seq data following the recommendations of the scverse ecosystem. It builds QC on five per-cell measurements.

*Count depth* is the total number of UMIs (unique molecular identifiers) or reads in a cell. The guidelines give 500-50,000 counts per cell as typical, with variation by protocol. A cell with few counts may be an empty droplet, debris or a poorly captured cell, and a bimodal distribution may mean that high- and low-quality cells are mixed.

*Gene detection* is the number of genes with at least 1 count. It tracks count depth strongly and usually falls between 200 and 5,000 genes per cell. Low values point to poor capture, and values under 200 suggest technical failure.

*Mitochondrial content* (MT%) is the share of counts from mitochondrial genes. A high value signals stress, apoptosis or lysis. Most tissues sit below 5%, metabolically active cells reach 10-15%, and cardiomyocytes and neurons are naturally higher.

*Ribosomal content* is the share of counts from ribosomal protein genes, named 'Rpl'/'RPL' for the large subunit and 'Rps'/'RPS' for the small one. It can reflect cell state or contamination, but a high value is not always bad, since metabolically active cells carry more ribosomes.

*Hemoglobin content* is the share of counts from hemoglobin genes and reveals blood contamination in non-blood tissue. It matters particularly for tissue samples such as brain and liver. The patterns '^Hb[^(p)]' and '^HB[^(P)]' select these genes while excluding Hbp1/HBP1.